A game developer named Rasmus had Claude Code run a long asset build as a background shell command inside a background session. Whenever the session's process restarted for an update, he relaunched the build by hand to be safe.

He no longer needs to. Background sessions are the ones listed in agent view (`claude agents`, a research preview). In Claude Code v2.1.196, background shell commands began surviving the session's process being stopped, restarted, or updated, including on Windows. The behavior is called a handoff, and anyone who doesn't want it can turn it off by setting an environment variable:

```bash
CLAUDE_CODE_DISABLE_BG_EXIT_HANDOFF=1
```

Rasmus leaves the variable unset on v2.1.196 or later, so his build outlasts the restart.